`WorkspaceID` is a config field on two beta platform clients in the Anthropic Go SDK. It appears on `anthropicaws.ClientConfig`, which `anthropicaws.NewClient(ctx, cfg)` takes for Claude Platform on AWS, and on `googlecloud.ClientConfig`, which `googlecloud.NewClient(ctx, cfg)` takes for Claude Models on Google Cloud (Anthropic managed). Each client also has an environment variable that can be set in place of the field: `ANTHROPIC_AWS_WORKSPACE_ID` for the AWS client and `ANTHROPIC_GOOGLE_CLOUD_WORKSPACE_ID` for the Google Cloud client.